**Claude button scaling**

The Claude button, used for sign-in and Linked billing in Claude Platform OAuth (beta), scales with its own font size. Height, padding, corner radius, logo and the gap between logo and words all grow or shrink along with the text. There are two exceptions: the 1-pixel border and the focus outline keep their sizes. The CSS writes those two in pixels and the scalable sizes in `em`:

```css
border-radius: calc(8em / 14);                  /* scales */
border: 1px solid var(--claude-button-border);  /* fixed */
outline: 2px solid var(--claude-button-text);   /* fixed */
```